Shortened session length in a Console account has three durations in its dropdown: 1 day, 3 days, or 7 days. A Console Admin selects one, and it becomes the maximum session length for all users in the organization, who must then sign in again after that period even if they have been actively using Claude. Enterprise organizations choose from a separate list.